**What gets attached to a deployment's sessions**

Sessions created from a Claude Managed Agents deployment can have files, GitHub repositories and memory stores attached to them. The Anthropic Terraform provider reports these attachments as they were given in the input, except that write-only credentials are left out. Its three variants are named `memory_store`, `github_repository` and `file`, and they appear in the read-only `resources` list of the `anthropic_beta_deployment` data source.

```text
resources.file
resources.github_repository
resources.memory_store
```